To stop billing a customer's Claude organization for Claude API usage, a developer usually takes one of two routes: a call from the back end through the API, or an unlink in the Claude Console by an Admin of the developer's organization. Customers hold the same power from their side, by unlinking the app, and the developer isn't told by Anthropic when they use it. Checking whether each customer is still linked is therefore the developer's task. The thing that ends in each case is the connection used by Linked billing, a beta feature.